**Self-test: GKE versions and the `v1beta1` sandbox move**

These exercises cover self-hosted Claude Managed Agents on Google Kubernetes Engine (GKE), where sandboxes must move from the Agent Sandbox `v1alpha1` API to `v1beta1`.

**1. Your cluster runs GKE 1.35. To which version do you upgrade for the move?**
Go to 1.36.3-gke.1767000 or a later 1.36 version, where GKE serves both APIs. The same applies to any cluster earlier than 1.36.3-gke.1767000.

**2. How do you know that the cluster is ready for the next step?**
Run this command and proceed as soon as it returns without an error. A `conversion webhook` error within the first few minutes means you should retry.

```bash
kubectl -n cma get sandboxes.v1beta1.agents.x-k8s.io,sandboxclaims.v1beta1.extensions.agents.x-k8s.io,sandboxtemplates.v1beta1.extensions.agents.x-k8s.io,sandboxwarmpools.v1beta1.extensions.agents.x-k8s.io
```

**3. After that upgrade, a teammate asks to roll back to release 0.16.0. Is it possible?**
No. Release 0.16.0 and earlier can be rolled back to only on GKE 1.35, and GKE can't return there.

**4. The 1.35 cluster is also due for a new self-hosted Claude Managed Agents release. Which change comes first?**
The release upgrade does, on any cluster before 1.36.3-gke.1767000. Start the `v1beta1` move only when you are confident that the new release will stay.

**5. What happens if nobody updates the stored versions on the custom resource definitions?**
Later GKE versions refuse new sandboxes. Run the following once for the cluster, and only after every object has been stored as `v1beta1`:

```bash
for crd in sandboxes.agents.x-k8s.io sandboxclaims.extensions.agents.x-k8s.io \
  sandboxtemplates.extensions.agents.x-k8s.io \
  sandboxwarmpools.extensions.agents.x-k8s.io; do
  kubectl patch crd "$crd" --subresource=status \
    --type=merge -p '{"status":{"storedVersions":["v1beta1"]}}'
done
```